Before connecting her bank, a librarian wants to know exactly what Claude would see and whether it could compare this spring's grocery spending with last spring's.

Through Personal Finance (beta on Pro, Max, and Ultra plans, US only), Claude can read the following for accounts she chooses to share:

- Bank names
- Account names, types, and last four digits
- Balances and credit limits
- Up to 24 months of transactions, with amount, date, merchant, category, and the bank's description

Up to two years of history can cover her comparison. As for account numbers, Plaid, the network that connects Claude to banks, passes along only the last few digits, usually four. There is one exception: if her bank writes a full number into an account's name or a transaction's description, Claude may see it there.